A general manager once received a data report where idle catalog parts and output booked to nonexistent jobs sat in one long list, and he stopped reading it. The data-consolidate skill in Anthropic's Claude for Manufacturing plugin keeps those two cases clearly apart. Class 1, the orphan record, references a key that does not exist on the other side at all, such as output against a work order missing from NetSuite. Class 6, the genuine one-sided record, is something like an ERP part that has never been produced, where the absence is consistent with the record's own type and dates. In both, the key is well-formed and no normalization finds a match. The skill separates them because an orphan is a problem and a one-sided record generally is not, and conflating them makes the whole report look like noise.